Sailing clubs buy a weather-briefing service that gets installed on whichever cloud each club's IT contractor prefers. Its maintainer keeps a table of model names per platform and expects to fill in six different values for Claude Sonnet 5.6.

Two values cover all six rows. The ID `claude-sonnet-5-6` works on the Claude API, on Claude Platform on AWS, on Microsoft Foundry, and on Claude Models on Google Cloud in both its Anthropic-managed and Google-managed forms. Amazon Bedrock is the exception: its ID is `global.anthropic.claude-sonnet-5-6`, meant for the `bedrock-runtime` endpoint.

The two AWS rows are the easy ones to confuse. Claude Platform on AWS takes the short ID, while Amazon Bedrock takes the long one, whose `global` prefix lets AWS route requests worldwide.